**Reading a response field that isn't documented**

*A Claude API response includes a property that the Ruby types don't describe. Do I have to drop down to raw HTTP and parse the JSON myself to get it?*

There's no need for that. In the Anthropic Ruby SDK, you read an undocumented response property with bracket syntax on the response object, passing the property name as a symbol:

```ruby
anthropic = Anthropic::Client.new
message = anthropic.messages.create(
  max_tokens: 1024,
  messages: [{role: "user", content: "Hello, Claude"}],
  model: :"claude-opus-5-6"
)

puts(message[:my_undocumented_property])
```

This works because response objects inherit from `Anthropic::Internal::Type::BaseModel`, which gives `obj[:prop]` access to all fields, including unknown ones. Pattern matching such as `obj => {prop: prop}` destructures known fields, so use brackets for the undocumented one.